Gwen, a systems administrator at a regional library, likes to see exactly which files land on her machine. She wants her AI coding agent to learn how to build interactive interfaces for the Model Context Protocol (MCP), and she prefers to place the files herself rather than run an installer.

The `create-mcp-app` skill can be installed manually. It is a folder of instructions and resources that teaches an agent to create MCP Apps, which are interactive UI applications using MCP tools and resources. Gwen first clones the ext-apps repository:

```bash
git clone https://github.com/modelcontextprotocol/ext-apps.git
```

She then copies the folder `ext-apps/plugins/mcp-apps/skills/create-mcp-app` into her agent's skills directory. The destination depends on the agent: on macOS or Linux it is `~/.claude/skills/` for Claude Code and `~/.gemini/skills/` for Gemini CLI, for instance.